**The 10-minute bucket window on the Claude Platform**

Within 10 minutes is how quickly a new customer bucket usually takes effect on the Claude Platform, though the wait can be longer, and data might go to Anthropic-managed storage in the meantime. The timing matters because zero data retention, no operator human review and no training on customer data apply only after the service is live with the customer's own bucket. Those three are the guarantees of Anthropic's Enterprise Frontier Safeguards (EFS).